**For Zoom Virtual Agent in an Android WebView, my understanding is that the bridge handlers have to be set up before any callbacks from the JavaScript side can be counted on. Correct? And which ones do I register?**

Correct. The Zoom plugin's `virtual-agent/android` skill, in Anthropic's knowledge-work-plugins repository, states this as one of its hard guardrails: "Initialize handlers before expecting JS callbacks."

The JavaScript bridge is the link through which the web page in the WebView calls back into your Java or Kotlin code. According to the skill, an app embedding Zoom Virtual Agent registers that bridge for three names:

- `exitHandler`
- `commonHandler`
- `support_handoff`

The order to follow is initialization of the handlers first, and only then reliance on callbacks arriving from the page.